About 400 lines is the target length for the operational and supporting-documentation part of a draft clinical trial protocol. Of that total, 50 lines go to the informed consent process (10.1), another 50 to study discontinuation and closure (10.2), and 40 to confidentiality and privacy (10.3), with further subsections after these three. Claude receives these allotments for Section 10, "Supporting Documentation and Operational Considerations," from the clinical-trial-protocol skill in the anthropics/healthcare repository that Anthropic maintains on GitHub.